Marta is publishing a Claude Code plugin for project coordinators, and a tester asks who decides how much of their workspace it can reach, and where they can read about that before installing.

The permissions in question are OAuth scopes. The authentication reference in the plugin-dev toolkit's mcp-integration skill says scopes are determined by the MCP (Model Context Protocol) server, and users see the required scopes during the consent flow, when they authorize access in the browser. The reference also advises plugin authors to document the required scopes in the plugin's README, with this example:

```markdown
## Authentication

This plugin requires the following Asana permissions:
- Read tasks and projects
- Create and update tasks
- Access workspace data
```

Marta can add a block of this shape listing her own server's permissions, so the tester can read them ahead of the consent step.